Deciding which Brevo problems to fix first, across consent, sender authentication, campaigns, automation and transactional email, is the purpose of one skill in a Claude marketplace plugin. To set those priorities, it examines the Brevo settings along with aggregate reports. The plugin is Brevo Skills – Automations.app, and the skill that performs this review is named brevo-account-audit.